**Q: Every time Claude for Manufacturing gives me the link to our quality dashboard, there's a line under it about checking who I share with. What's that about?**

That is the sensitivity line for the Quality Register, the plugin's dashboard of NCRs (nonconformance write-ups). Claude for Manufacturing requires that every line reporting the register's URL be followed by this exact text:

> *Internal: it lists customer names and notification deadlines. Check who you share it with.*

The register is internal because customer names and customer-notification deadlines appear on it. The dashboard stays private until you share it yourself in claude.ai, and no skill shares it for you, so the reminder is addressed to the person who makes that choice.